Planning which products a transcript export can rely on means sorting them by maturity in Anthropic's Compliance API. The Claude add-ins for Google Docs, Google Sheets, and Google Slides sit in beta, as do Claude Tag, Claude Science, Claude in Chrome, and the new projects experience. For Claude for Microsoft 365, Claude Code, and Cowork sessions, the local and remote session endpoints are stable.